The Amplitude connector is an optional part of the setup for a pattern consistency audit in Claude Cowork, the task in which Claude finds existing surfaces that use a similar design pattern and recommends one to reuse. Once connected, Amplitude lets Claude pull engagement and conversion for each surface it finds. Those numbers ground the reuse recommendation in data.